Rampify, an SEO and AI search visibility plugin in the Claude marketplace, treats its Google Search Console connection as optional. A user who does connect Search Console gains three additions, according to Rampify's listing: indexing status, performance data and optimization suggestions. The stated requirement for using the plugin is a Rampify account with a site added.